**SDK names for `stop_details`, `resumption` and `token`**

`stop_details` holds the sign that a request in a Claude Message Batch paused under Resumable Messages (beta). On a `succeeded` result's message, a `resumption` object inside it with `type` set to `available` means the request paused, and `token` contains the resumption token. Spellings differ by SDK language. Java and PHP write `stopDetails`. C# and Go write `StopDetails`, and they also capitalize the other two fields as `Resumption` and `Token`.